**Creative work seems hard to measure. How did Sett evaluate whether its Claude-based system was doing a good job?**

Sett broke the problem into smaller pieces. According to Anthropic's case study, the company invested significant effort in building evaluation systems when it implemented Claude. It divided the complex creative task of making playable ads, the interactive mini-games used to acquire users for mobile games, into component sub-evaluations. That let Sett measure performance at each stage of the work. The case study notes that implementation moved quickly once the decision to build on Claude was made.